Separation of duties, in a repository where Claude reviews pull requests, holds only if branch protection requires a person's approval. A plain count of required approvals is not enough, because GitHub can count a bot's approving review toward it. The safeguards are to require review from code owners, give every path an owner, make sure those owners are people, dismiss approvals when new commits are pushed, turn off bypass, and keep code owners' credentials away from agents.